Hoping to save a round trip, the maker of a museum audio-guide chatbot expects one call to both condense the tour so far and answer the visitor. The parser looks for a text reply, finds none, and throws.

Nothing went wrong on the Claude API side. With on-demand compaction (beta `compact-2026-09-04`), a request that includes `"compaction": {"type": "summarize"}` is a summarizing call only. When it succeeds, the response contains a single signed `compaction` block and no other content, and it ends with:

```json
"stop_reason": "compaction"
```

The chatbot should route this response to its history code instead of the display. It checks for that `stop_reason` and saves the block. On the next request, it removes exactly the summarized messages from the front of the history and puts the block first. Visitor answers come from ordinary turns.